**Briefing: Two Common Failures With the Zoom Windows Meeting SDK**

*Scope.* The zoom-meeting-sdk-windows skill, part of the partner-built Zoom plugin in Anthropic's knowledge-work-plugins repository on GitHub, names three "most critical" documents for developers using the Zoom Windows Meeting SDK. Two of them deal with failures: one that appears while the program runs and one that appears while it compiles.

*Runtime failure: callbacks never fire.* The skill labels this the most common issue. By its estimate, 99% of "callbacks not firing" problems come from a missing Windows message loop, because the SDK requires the application to run a `PeekMessage()` loop. The skill's authors described this as the hardest bug to find during their development, and said it took about 2 hours. Their write-up, `troubleshooting/windows-message-loop.md`, explains why the loop is required, how to implement it correctly and how to diagnose callback issues.

*Build failure: the code does not compile.* The skill attributes these errors to dependency bugs in the SDK's own headers. Its Build Errors Guide, `troubleshooting/build-errors.md`, gives the required include order and a fix for each of three missing items:

- `<cstdint>`
- `AudioType`
- `YUVRawDataI420`

*Where to look first.* For build errors, the skill's reading order starts with the Build Errors Guide, then moves to Interface Methods for abstract class errors and Common Issues for linker errors. For runtime errors, it starts with the Windows Message Loop document, then moves to Authentication Pattern for auth timeouts and Common Issues for error code tables.